**Reporting shell failures to Claude with the bash tool**

The bash tool in the Claude API (current version `bash_20250124`, no beta header required) is a client tool. Claude replies with a `tool_use` block naming a command, and your application runs it and answers with a `tool_result` block. Since the shell belongs to your application, Claude learns that something went wrong only when you say so.

A failed command or a broken session is reported through the ordinary result channel. Put the error message in the `content` of the `tool_result` and set `is_error` to `true`. That flag marks the tool call as failed. The block travels in a `user` message and carries the `id` of the original `tool_use` block as its `tool_use_id`.

Here is the message for a command that ran too long:

```json
{
  "role": "user",
  "content": [
    {
      "type": "tool_result",
      "tool_use_id": "toolu_01A09q90qw90lq917835lq9",
      "content": "Error: command did not finish within 30 seconds",
      "is_error": true
    }
  ]
}
```

Failures reported by the shell itself use the same structure, and only the text differs:

| Situation | Example `content` | `is_error` |
| --- | --- | --- |
| The command doesn't exist | `bash: nonexistentcommand: command not found` | `true` |
| The session lacks permission | `bash: /root/sensitive-file: Permission denied` | `true` |
| The deadline passed | `Error: command did not finish within 30 seconds` | `true` |

The timeout case involves work before the report. When a command passes its deadline, the application stops the shell along with everything the command launched, restarts the session, and then sends the timeout message as an error result.